Luis runs a property-management platform and wants a separate container of agent memories for each building. He has been writing code that appends random suffixes to labels so no two collide, and he wonders whether that is necessary.

It isn't. When he creates a memory store with the Managed Agents beta of the Claude API on Amazon Bedrock (`POST /anthropic/v1/memory_stores`), the `name` parameter doesn't have to be unique; the store's `id` is what is unique. Several buildings can each have a store called "Maintenance History". The rules that do apply are a length of 1 to 255 characters and no control characters, so Luis should strip those from any building label he reuses. The name is shown to the agent in sessions that attach the store, so a readable label serves better than a random string.